At an engineering consultancy on Claude Enterprise, user profiles in PingOne hold more than one email-like field. Oren is turning on account provisioning and is tempted to pick whichever field looks tidiest, without checking what a colleague chose when setting up sign-in.

That choice matters. For SCIM provisioning from PingOne to Claude, available on Enterprise plans and eligible Console organizations only, `emails[primary].value` is mapped to the PingOne Email Address attribute. This is the same attribute that the SAML application maps `email` to. It is critical that SAML (sign-in) and SCIM (provisioning) draw from identical attribute sources. An SSO/SCIM email mismatch is a known troubleshooting issue with Ping Identity, so Oren checks that both mappings point at Email Address before going further.